**A teammate says Claude Code has a `/config` toggle for auto-installing the editor extension, but I scrolled through the list in my standalone terminal app and didn't spot it. What's it called?**

The label is **Auto-install IDE extension**, and it appears in `/config` when you run Claude Code inside a VS Code or JetBrains terminal. Start Claude Code in one of those terminals and open `/config` there.

That entry corresponds to the global config key `autoInstallIdeExtension`, which controls whether `/ide` installs the Claude Code IDE extension. You can also set the key by hand in `~/.claude.json`. Claude Code ignores it in `settings.json`.